Head chefs using a restaurant inventory app want the final say before the agent places a supplier order. The order goes through `place_order`, a custom tool that the app's own backend executes.

Claude Managed Agents (beta) marks such a call with `evaluated_permission` set to `ask`, which happens under an `always_ask` policy, or under `auto` when the server reaches no determination. For an `ask` call, the application first sends a `user.tool_confirmation` event that approves or denies it, and runs the tool only if it approved. With the Python SDK, passing the tool-use event's ID as `tool_use_id`:

```python
client.beta.sessions.events.send(
    "sesn_011CZkZAtmR3yMPDzynEDxu7",
    events=[
        {
            "type": "user.tool_confirmation",
            "tool_use_id": "sevt_011CZkZbMpR8aS3Wtv5Yq2Ln",
            "result": "allow",
        },
    ],
)
```

After approval, the backend places the order and sends the tool's result. If the chef declines, it sends `"result": "deny"`, optionally with a `deny_message`, and places no order.